Consensus is a connector listed in the Claude marketplace, where it carries the tagline "Explore scientific research." Its job is to connect Claude to peer-reviewed scientific literature. According to the listing, a person asks a research question in plain language, and Consensus returns the most relevant studies so that answers can cite the research behind them.